Flat-pack furniture buyers get step-by-step assembly help from a chatbot running `claude-haiku-5-5`. Its developer wants automatic grades for the answers and plans to reuse the one model constant already in the codebase, since that model is also cheap enough to grade on every pull request.

That plan makes the model under test its own judge, which an eval of a Claude app should avoid. The judge is the second Claude call that reads an output and grades it, and it should not be the exact model that produced the output. With the chatbot on `claude-haiku-5-5`, the developer can judge with `claude-sonnet-5-6`, the balanced option, or with `claude-opus-5-6` if the criteria are nuanced.

```python
APP_MODEL = "claude-haiku-5-5"
JUDGE_MODEL = "claude-sonnet-5-6"
assert JUDGE_MODEL != APP_MODEL
```

If the chatbot later moves to `claude-sonnet-5-6`, the judge has to change too.